**yolo-tuning (Ultralytics YOLO plugin)**

The `yolo-tuning` skill is part of the Ultralytics YOLO plugin listed in the Claude marketplace. Its description says to use it when improving or comparing Ultralytics YOLO models in Ultralytics Platform or in code, or when running hyperparameter search or autotraining. Two topics it names are Platform experiment comparison and a systematic improvement playbook.